`subprocess.run` is the call that executes each shell command inside `run_bash`, the bash handler of Anthropic's orchestration mode example (Python SDK, Claude API, `claude-opus-5-6`):

```python
without_keys = ["env", "-u", "ANTHROPIC_API_KEY", "-u", "ANTHROPIC_AUTH_TOKEN"]
proc = subprocess.run(
    [*without_keys, "bash", "--norc", "-c", command],
    cwd=WORK_DIR,
    capture_output=True,
    text=True,
    errors="replace",
    timeout=BASH_TIMEOUT_SECONDS,
)
```

The `env` prefix unsets both credentials, and `--norc` skips `~/.bashrc`, which could export them again. The keys stay out of the command's environment. None of this is a sandbox: the command keeps the permissions of the process that launched the program.